Significantly higher output token use is the possible cost of letting edited Messages API requests proceed without Claude's earlier encrypted reasoning. For that reason, an integration hitting preserved thinking errors should be updated, with the workaround kept only until the update is done. Such errors reach every Claude Mythos 5.2 and Claude Fable 5.2 account, and reach Claude Haiku 5.5, Claude Sonnet 5.5, Claude Opus 5.5, and Claude Fable 5.1 accounts dating from August 31, 2026 (00:00 UTC) or later. The workaround is the opt-in to drop affected thinking blocks.